Students type "explain page 12" into a chemistry tutoring app. The textbook PDF opens with several pages of front matter, so the number printed in the footer differs from the one in the viewer's toolbar. The developer's template also puts the question ahead of the file.

Two practices for PDF support in the Claude API apply. The PDF should come before the text in the request, and prompts should cite logical page numbers, meaning the ones a PDF viewer displays. In Python, with `file_upload` returned by a Files API upload:

```python
"content": [
    {"type": "document", "source": {"type": "file", "file_id": file_upload.id}},
    {"type": "text", "text": "Explain the reaction on page 26."},
]
```

Here 26 is the viewer's number. The app can ask students for that number instead of the printed one.